Code that runs and a prompt that suits its model are separate goals when Text Completions calls move to the Messages API for the `anthropic` Python SDK 1.x. For the first goal, check whether the pinned Claude model is still served: keep it if so, and otherwise substitute `claude-opus-5-6` and make that change clearly visible to whoever owns the code. For the second, audit the completions-era prompt and validate it against the model now receiving it through `client.messages.create()`.

```python
# Before
client.completions.create(model="claude-2.1", ...)

# After (claude-2.1 is retired)
client.messages.create(model="claude-opus-5-6", ...)
```